Noor, a data engineer, has a helper agent that reads many logs and fills its context quickly, and she wants it to shrink its history sooner than her main conversation does. She also wants all steps of her multi-agent workflows on one model without disturbing her other helpers.

Claude Code 2.1.296 added a control for each goal. The `autoCompactWindow` field can go in subagent frontmatter or in `--agents` definitions, and it lets a subagent auto-compact earlier than the main conversation's window. Noor adds it to the log reader's definition.

For the workflows, she sets this variable:

```
CLAUDE_CODE_WORKFLOW_SUBAGENT_MODEL
```

It runs every workflow agent on one model, while other subagents keep theirs. Her log reader, when used outside a workflow, stays on the model it already had.